`skill_id` and `id` both appear in the schema of `anthropic_skill`, a data source in the public beta Anthropic Terraform provider (`anthropics/anthropic`). Each is a String described as the unique identifier for the skill. They differ in role: `skill_id` is an optional argument, while `id` is a read-only attribute. The same caution applies to both: "The format and length of IDs may change over time."

```hcl
data "anthropic_skill" "example" {
  skill_id = var.skill_id
}

output "skill_id" {
  value = data.anthropic_skill.example.id
}
```